**`write:claude_tag`: a scope that can add code to sessions**

An Enterprise Admin API key carrying `write:claude_tag` can put code into Claude's sessions in Slack. The route is a Claude Tag Bundle, which gives Claude tools in the channels and workspaces it's attached to and loads plugins into sessions. Once the key adds a plugin, that plugin's hooks and MCP servers run in the sessions that use the Bundle. An organization should therefore limit who holds a key with this scope. This applies to the Claude Tag API, a beta available to Claude Enterprise organizations only.